**As I understand it, the `auto` check in Claude Managed Agents ignores web pages and tool output, so nothing my agent fetches can sway a permission decision. Correct?**

That overstates it. Under the `auto` permission policy, where the server evaluates each tool call, a tool result, a fetched webpage, an MCP server's response and a message between session threads do not count as your intent. That status goes to text in `user.message` events and in the description of a `user.define_outcome` event.

Not counting as intent is different from being ignored. The server can read that content, and text in it can influence a decision, even toward allowing a call. Where a person must review a tool's calls before they run, set that tool to `always_ask`.